# Design note: wrapping Get Tunnel in an internal tool

**Goal.** An internal dashboard shows one MCP tunnel at a time. It gets the data from Get Tunnel, `GET /v1/tunnels/{tunnel_id}`, in the Claude API's Tunnels API.

**Response model.** The endpoint returns a `BetaTunnel` object, which represents an MCP tunnel. The wrapper is modeled on the example 200 response, a JSON object with these fields:

| Field | Example value |
|---|---|
| `id` | `"id"` |
| `archived_at` | `"2019-12-27T18:11:19.117Z"` |
| `created_at` | `"2019-12-27T18:11:19.117Z"` |
| `display_name` | `"display_name"` |
| `domain` | `"domain"` |
| `type` | `"tunnel"` |

The dashboard formats `created_at` and `archived_at` as timestamps and shows `display_name` and `domain` next to `id`. It can check that `type` equals `"tunnel"` before rendering.

**Request headers.** Get Tunnel marks `anthropic-version`, `anthropic-beta` and `anthropic-workspace-id` as optional. The first and third are strings, and `anthropic-beta` is an array of AnthropicBeta values. The wrapper lets callers set `anthropic-version` and `anthropic-workspace-id` if they choose. It treats `anthropic-beta` differently and always includes `mcp-tunnels-2026-06-22`, because the Tunnels API requires that value despite the optional label.

**Stability.** Research preview is the Tunnels API's present status, and it may change without a deprecation period. For that reason the dashboard never reads the raw JSON directly. One function makes the request and converts the `BetaTunnel` object into the dashboard's own record, so the path, the beta header value and the field names each live in a single place that can be updated if the API changes.